**Q: I've only used Claude for plain text answers. Can it make an actual spreadsheet or slide deck, maybe a chart too?**

Yes to all three. Claude can create and edit files, including Word docs, spreadsheets, presentations, and other file types. It can also produce visual and interactive content such as charts, diagrams, and interactive web apps. You could ask Claude for a spreadsheet, a presentation, and a chart rather than settling for text in the chat. One condition applies at work: in Claude Enterprise, administrators have controls over visual content generation features, so your organization's settings govern those features.